**Q: My team treats Claude Code as a tool that writes code and nothing more. Did Anthropic say companies use it for anything else?**

It did. Chapter 7 of Anthropic's guide "Scaling agentic coding across your organization" is titled "Beyond the obvious: innovative agentic coding applications." In it, Anthropic said that organizations like Brex and Rakuten were discovering that Claude Code's capabilities extend far beyond basic code generation into transformative business processes. The chapter opens with the remark that the most exciting agentic coding use cases often come from unexpected places.

Keep the date in mind when you cite this. The guide notes that it reflects insights as of August 2025, and that best practices continue to emerge because agentic coding is evolving rapidly.